# Before you adopt thinking blocks: a briefing for Claude Platform evaluators

When Claude thinks before answering, the Messages API returns that work in thinking blocks. Four things are worth knowing before a trial.

**Where the feature runs.** Its status is stable on each of these platforms: the Claude API; Amazon Bedrock and its bedrock-runtime variant; Claude Platform on AWS; the Anthropic managed and Google managed forms of Claude Models on Google Cloud; and Microsoft Foundry. It qualifies for zero data retention (ZDR), subject to restrictions for Covered Models.

**Which models support it.** Supported 5-series and preview models are `claude-fable-5-2`, `claude-mythos-5-2`, `claude-fable-5-1`, `claude-mythos-5-1`, `claude-fable-5`, `claude-mythos-5`, `claude-mythos-preview`, `claude-opus-5-6`, `claude-opus-5-5`, `claude-opus-5`, `claude-sonnet-5-6`, `claude-sonnet-5-5`, `claude-sonnet-5` and `claude-haiku-5-5`. Supported 4-series models are `claude-opus-4-8`, `claude-opus-4-7`, `claude-opus-4-6`, `claude-sonnet-4-6`, `claude-opus-4-5-20251101` and `claude-haiku-4-5-20251001`.

**What changes in the response.** The answer is no longer reliably the first item in `content`, because thinking blocks come ahead of `text` and `tool_use` blocks. Their number varies from zero to several in succession, and each contains reasoning or one progress update. If server tools run, additional thinking blocks may follow a tool result inside that same response. Select blocks by type, not position.

**What happens to cost and history.** Under `display: "summarized"`, the `thinking` field holds a summary that preserves the key ideas. Another model writes it, and the thinking model is never given it. Output tokens reflect the whole reasoning, however short the summary is. Existing conversations can join the trial as they are: with adaptive thinking, an assistant message that lacks a thinking block is valid, even when it came from a model or setting that did no thinking.